Subtraction is how the Claude token gap between an old and a new version of a text is found. Send the old version in one call, send the new version in another, and subtract the first `input_tokens` value from the second. With a helper `count` that returns that value for a string, the expression is `count(after) - count(before)`. Separate calls are needed because the Claude API's `count_tokens` endpoint is stateless.